During a whole-class review, a seventh-grade teacher once found that Problem 3 had slightly different numbers on two of her leveled handouts. She wants to be sure every group is solving exactly the same questions.

The math reference of Anthropic's `k12-lesson-differentiation` skill handles this by telling Claude to pull worksheet problems one at a time from the shared data, each followed by a workspace block:

```json
{"type": "from_shared", "key": "tN", "label": "N"}
```

Here N is the problem number, and `tN` is the key holding that problem in the core set shared by all tiers. Since each worksheet references the same key, the problem text is identical on all three tiers and is never re-typed.

Work space after each problem is automatic. For that reason the skill tells Claude not to add answer boxes for problems.